Work finished in January that earns no revenue until the middle of the year was the consequence of carbon audits lasting three to six months. A second problem came from manual data collection and processing, which made it more likely that errors would be found late, when fixing them was hard and expensive. Anthropic's case study reports both as problems that the carbon removal company Charm Industrial faced before it adopted Claude.